**Q: Valid values for `crossSessionInbound` in Claude Code? I tried `"allow"` and got a warning.**

There are exactly three: `"accept"`, `"hold"` and `"refuse"`. `"allow"` isn't on that list, and Claude Code answers any value outside the list with a configuration warning that names the permitted choices:

```
"crossSessionInbound" must be one of "accept", "hold", "refuse"
```

Replace your value with one of the three, spelled as the warning shows it. For example:

```
"crossSessionInbound": "accept"
```

The warning is the same whether you use the Claude Code CLI, the Desktop app or a cloud session, since all three wrap the same CLI.